Effort, a per-request Claude Platform control that exchanges cost for intelligence, was tested at `medium` on Claude Fable 5 across four benchmarks: WideSearch, DeepWideSearch, BrowseComp and GDPval. On each one, `medium` scored as accurately as the model's default effort, and it did so at about 70% to 87% of the default's cost. Anthropic found no measurable gain from the default on any of the four. Since many of the benchmarks Anthropic uses are public, the result should be confirmed on a developer's own tasks.